The mcp-integration skill belongs to the plugin-dev plugin in the GitHub repository anthropics/claude-plugins-official. It gives guidance on adding Model Context Protocol (MCP) servers to Claude Code plugins, and it lists four server types: stdio, SSE, HTTP and ws. The stdio type runs a local process, SSE stands for Server-Sent Events, HTTP covers REST APIs, and ws is the skill's label for WebSocket. Choosing one of these four is the first step in the skill's implementation workflow.